**An email says Anthropic has a newer service account for Google Cloud KMS keys. Should I grant that one access for CMEK?**

No. For customer-managed encryption keys (CMEK) on Google Cloud KMS, Anthropic's service account is this address, and you should use only this one:

```text
anthropic-cmek-client-us@gcp-anthropic-cmek-clients.iam.gserviceaccount.com
```

Never substitute an address that reached you by email or chat. Compare the principal in your IAM grant against the address above before saving it.

That account gets two roles, both granted on the key itself: `roles/cloudkms.cryptoKeyEncrypterDecrypter` (shown in the Google Cloud console as Cloud KMS CryptoKey Encrypter/Decrypter) and `roles/cloudkms.viewer` (Cloud KMS Viewer).